It is Monday morning at a veterinary clinic, and the practice manager, Dana, is working out the week's coverage. She needs to know who is away, whether one of her technicians has enough paid time off (PTO) left for a long weekend, and she has a leave request waiting for her sign-off. She also wants to book a day off herself.

With BambooHR connected to Claude through the Claude marketplace listing, all four tasks can go to Claude. Claude can check who's out this week and how much PTO someone has left, and it can both submit and approve time off requests. Dana asks who is out, asks for the technician's remaining balance, has Claude approve the waiting request, and has it submit her own. The requests run under the access of the BambooHR account that connected.